The `review-pr` command of the pr-review-toolkit plugin can launch its review agents in two ways. In the sequential approach, agents run one at a time and each report is complete before the next begins, which is easier to understand and act on and good for interactive review. The parallel approach is used when the user requests it:

```
/pr-review-toolkit:review-pr all parallel
```

It launches all agents simultaneously, is faster for a comprehensive review, and returns the results together.